Risk detection suits self-hosted Claude Managed Agents that handle code, credentials, or internal systems. It can show when an agent misuses that access, so nobody has to read every session history. Two limits apply. Claude Haiku 5.5, which performs the reviews, can miss risky behavior or flag a session by mistake. In addition, checks skip very large sessions.